Eager to see output, a developer building a release-notes generator plans to start with the conversation itself and sort out the assistant's setup later. Claude Managed Agents requires the opposite order. A Session, the stateful interaction at `/v1/sessions`, references a pre-created agent by ID, so the agent has to exist first. Every flow starts with `POST /v1/agents`, which creates the Agent: the persisted, versioned object that holds the model, system prompt, tools, MCP servers and skills. For the release-notes tool, the first step is to create an agent whose system prompt describes the house style and whose tools suit the job. The developer saves that agent's ID. A session can then be started with the ID, an environment (the template for container provisioning) and initial instructions naming the release.